**Why does this response contain both `has_more` and `next_page`?**

*I'd learned that the Claude API has two pagination styles and that `has_more` belongs to the ID-based one. Now I'm looking at a response mixing them.*

The split isn't that clean. One style, used by Message Batches, Models and several Admin API endpoints, takes `after_id`/`before_id` and returns `has_more`/`first_id`/`last_id`. The other, used by most Claude Managed Agents (beta) lists, takes a `page` cursor and returns `next_page`. Some endpoints in that second group also return a `has_more` boolean next to `next_page`.

Your response is therefore a `page`-scheme one, and you continue by sending the `next_page` value as `page`. Because only some endpoints include the boolean, don't assume it's there. The fields vary, so check the endpoint's reference page for its exact set.